**What's `media-erasure` for in the EFS stack, and how far does it reach?**

Anthropic's media purge runs through it. In the Enterprise Frontier Safeguards (EFS) CloudFormation template for a customer-held S3 bucket, `anthropic-efs-${RoleDigest}-media-erasure` (`RoleDigest` is the stack's 20-character naming parameter) has a policy with just two statements:

- `ListMediaVersions` allows `s3:ListBucketVersions` for the prefixes `media/*` and `safeguards-data/media/*`.
- `HardDeleteMediaVersions` allows `s3:DeleteObjectVersion` on objects under `media/` and `safeguards-data/media/`.

The role can therefore find media versions and permanently delete them, and that is the whole of its reach. It has no grant to read or write objects, none on the bucket's KMS key, and none on other folders such as `slab/`.